**Q: I typed `/loop` in Claude Code by accident with nothing after it, and Claude started working. What is it doing?**

It is running Claude Code's built-in maintenance prompt, which `/loop` uses when you give no prompt and have no `loop.md` file defining your own default. Every iteration follows the same order. Claude first continues any unfinished work from the conversation. Next it tends to the pull request for the current branch, which covers review comments, failed CI runs and merge conflicts. When nothing else is pending, it runs cleanup passes such as bug hunts or simplification. Before a run pushes or deletes anything, it goes through your session's permission checks. On Amazon Bedrock, Claude Platform on AWS, Google Cloud's Agent Platform and Microsoft Foundry, or with feature-flag fetching turned off, this prompt requires Claude Code v2.1.248 or later.